Memory stores, the Claude Managed Agents feature that carries information across sessions, are in beta on four platforms: the Claude API, Amazon Bedrock, Claude Platform on AWS, and Claude Models on Google Cloud (Anthropic managed). A restriction applies to the last two. On Claude Platform on AWS and on Claude Models on Google Cloud (Anthropic managed), sessions that run on self-hosted environments can't use memory stores.